**I like having everything in Git. Should the Secrets for my Claude Enterprise MCP tunnel be part of the Argo CD Application's manifests too?**

Two of them should stay out. The first is the setup token's Secret, `tunnel-setup`. The setup token lets the stack's setup component add a certificate authority (CA) to the tunnel, and that component runs before Argo CD applies the Application's manifests. Create the Secret separately beforehand.

The second applies if you chose the **Your own CA** option, where you create the CA and hand it to the setup component in a Secret named `tunnel-ca`. Keep `tunnel-ca` out of the Application's manifests as well, so that an Argo CD prune can't remove it.